**Q: Recurring jobs in Claude Code. Which loop type, and when does it end?**

Use a time-based loop, built with `/loop` or `/schedule`. In the Claude Code team's June 2026 taxonomy, a specified time interval triggers this kind of loop. It stops when you cancel it or when the work completes, for example when the PR merges or the queue is empty.

The team recommends it for recurring work, such as summarizing Slack messages every morning, and for interfacing with external environments or systems, such as a PR that may receive code reviews or fail CI. To manage usage, set longer intervals or react based on events rather than time.